**Q: My skill depends on an MCP server that sometimes won't connect. What would error handling for that look like in the skill's instructions?**

Anthropic's guide to building skills for Claude illustrates error handling with almost this case, a sample "Common Issues" section for a "Connection refused" error from an MCP server (the server that gives the skill its tool access):

```markdown
## Common Issues

### MCP Connection Failed
If you see "Connection refused":
1. Verify MCP server is running: Check Settings > Extensions
2. Confirm API key is valid
3. Try reconnecting: Settings > Extensions > [Your Service] > Reconnect
```

The sample quotes the error text and then gives three ordered checks: whether the server is running, whether the API key is valid, and finally a reconnect attempt.